Where does programmatic tool calling run? The feature, which lets Claude call your tools from code inside a code execution container, has stable status on four platforms: the Claude API, Claude Platform on AWS, Claude Models on Google Cloud (Anthropic managed), and Microsoft Foundry (hosted on Anthropic). It requires a supported model and the code execution tool at version `code_execution_20260120` or later.